Fatima maintains an internal app at a logistics company and is fixing a small bug in Anthropic's Ruby SDK. Along the way she thinks of a handy new setting that users could switch on from their shell environment, and she considers tucking it into the same change.

The `CLAUDE.md` guide in anthropic-sdk-ruby advises against it. New public surface is a maintainer call rather than something to slip into a fix. The guide's examples are a `BaseTool` DSL keyword, a constructor option and an env-var name, and Fatima's idea is the last of these.

She should also expect a particular question. The guide says "How do we already do this elsewhere?" is usually the first review question, since new code is meant to follow existing shapes. Fatima checks how similar code already works, keeps her fix narrow and leaves the new variable to the maintainers.